**Using provisioned Bedrock capacity before overflow**

To spend an Amazon Bedrock provisioned allotment before anything else, order the Claude apps gateway's upstreams from primary to last resort:

```yaml
upstreams:
  - name: bedrock-pt
    provider: bedrock
    region: us-east-1
    auth: {}
  - name: bedrock-od
    provider: bedrock
    region: us-west-2
    auth: {}
  - name: bedrock-acct2
    provider: bedrock
    region: us-east-1
    auth:
      aws_access_key_id: ${ACCT2_AKID}
      aws_secret_access_key: ${ACCT2_SK}
  - name: anthropic-fallback
    provider: anthropic
    auth:
      api_key: ${ANTHROPIC_API_KEY}
```

Overflow goes to on-demand capacity in `us-west-2`, then a second account, then the direct Anthropic API, where different terms apply. What makes `bedrock-pt` provisioned is the `models:` block: map the model to the provisioned-throughput ARN for that name and leave on-demand IDs on the other Bedrock upstreams.